**Q: After /alts-brief writes the file, what does the chat message look like? Does Claude walk me through all the positions?**

It isn't meant to. The /alts-brief skill in Anthropic's Claude for Financial Advisors plugin follows a rule it calls the Summary-First Convention. The chat reply opens with the same Executive Summary that opens the brief, using the same sentences rather than a second version, and then closes. The position table and flags stay in the file.

The close is one short set with nothing between its parts. It normally holds two to four directions to go deeper, the format question (whether you want the brief converted to .docx or .pdf), and the open questions from the file's "For the advisor" section, asked again.